The safety lead at a small device company sponsoring a trial gets word from a site about a serious, unforeseen effect linked to the product. She starts looking into it and asks when the findings are due.

The NIH/FDA protocol template in Anthropic's clinical-trial-protocol skill (anthropics/healthcare repository) covers this in its example text for device protocols, citing 21 CFR 812.150(b)(1). A sponsor who evaluates an unanticipated adverse device effect under 812.46(b) shall report the results to the Food and Drug Administration (FDA), all reviewing Institutional Review Boards (IRBs) and participating investigators within 10 working days after the sponsor first receives notice of the effect.

Her clock therefore began when notice first arrived, not when the evaluation ends. The duty can continue afterward: the sponsor shall submit such additional reports concerning the effect as FDA requests.